**Annotated session log: getting eval inputs approved in `/claude-api build-eval`**

The `/claude-api build-eval` workflow builds an eval for a Claude-powered app: input cases, a runner and a grader. This log follows the review of 36 inputs for a recipe assistant, sampled from production transcripts.

**Builder:** All 36 inputs are in the review file. 22 are tagged `substitution`, 11 `scaling` and 3 `timing`. Do they represent what your app sees? What is missing, and what doesn't matter?

*Note.* The owner gets every case instead of a digest. The remark about the set is made of counts; "looks reasonable" would give the owner nothing to check.

**Owner:** Mostly, but timing questions are far more common than that.

*Note.* This reply is not a yes. The objection has to be fixed and the set shown again.

**Builder:** I added 7 timing cases, for 43 in total. One needs your label. The user wrote: "Can I halve this and still bake it 40 minutes?" Is that `scaling` or `timing`?

*Note.* The relevant line sits inside the question. A request to "label case 29" would send the owner searching.

**Owner:** Timing.

**Builder:** Updated, and here is the revised file. These came from production transcripts, so are you comfortable with this exact set living in your repo?

**Owner:** I read them. Yes to the cases and yes to the repo.

*Note.* Work on grading begins only now. The owner will believe the final score because they looked at the cases behind it and accepted them. An eval built without that step can be run, but in practice its result gets ignored.